Server-side fallback on the Claude API lets another model take over a refused request, and the response that follows has defined contents. Claude Platform specifies what that response holds in two cases, with streaming and without streaming. It also specifies what the application sends back on the next turn, which matters for any conversation that continues after a fallback has happened.